Treating it as a deployment tool is, by the skill's own account, the most common way to misjudge `custom-connector` in the Claude for Manufacturing plugin. The reasoning is that a Claude skill delivers artifacts, such as a wrapper, a view definition or an export specification, while standing up and hosting infrastructure falls outside what it does. That limit shapes how far the skill can take a connection at every level of access it considers.